A logistics company is building an agent in Go that prepares nightly shipment reports. Its developer wants to state one baseline rule for how the agent's built-in tools are permitted to run, written in a single place instead of repeated tool by tool.

Claude Managed Agents (under `client.Beta` in the Go SDK) provides that place. The agent toolset, meaning the built-in collection of tools, has a `DefaultConfig`, and within it a `PermissionPolicy` that serves as the toolset's default. To choose the auto policy, she sets the union's `OfAuto` field to an empty `anthropic.BetaManagedAgentsAutoPolicyParam`:

```go
Tools: []anthropic.BetaAgentNewParamsToolUnion{{
    OfAgentToolset20260401: &anthropic.BetaManagedAgentsAgentToolset20260401Params{
        DefaultConfig: anthropic.BetaManagedAgentsAgentToolsetDefaultConfigParams{
            PermissionPolicy: anthropic.BetaManagedAgentsAgentToolsetDefaultConfigParamsPermissionPolicyUnion{
                OfAuto: &anthropic.BetaManagedAgentsAutoPolicyParam{},
            },
        },
    },
}},
```

The setting sits inside `BetaManagedAgentsAgentToolset20260401Params`, which is one entry in the `Tools` field of `anthropic.BetaAgentNewParams`. It is therefore part of the agent definition sent to `client.Beta.Agents.New`.